A startup founder is tempted to have his Zoom note-taking app ask for every permission up front, in case a future feature needs one. The scopes reference in the partner-built Zoom plugin for Claude (anthropics/knowledge-work-plugins) advises otherwise. It gives three best practices for OAuth scopes, the permissions that are requested during authorization and define what an app can access.

The first is to request minimum scopes, only what the app needs. If his app just views meeting details, that means `meeting:read` and not `meeting:master`, which grants full meeting access. The second is to explain to users why each scope is needed. The third is to handle denied scopes with a graceful fallback, so his app needs a planned behavior for the case where a requested permission is refused.